# Exercise: will Claude search for this prompt?

Adding the web search tool to a Claude API request makes searching possible without making it mandatory. The tool supplies real-time web content from beyond the model's knowledge cutoff, and answers that draw on search results come with citations. For each prompt below, predict whether Claude Opus 5.6 searches the web or answers directly.

1. "What did the central bank announce this week?"
2. "Explain how a hash table handles collisions."
3. "Write a limerick about a lighthouse."
4. "What was the score in last night's match?"
5. "Summarize the essay I pasted above."
6. "Look up who runs this company now."
7. "Good morning!"

**Answers.** Prompts 1, 4 and 6 lead to a search, because each depends on information that is current, changing or outside the training data. The first concerns a recent announcement. The fourth asks for a score, which belongs with current prices, rates and statistics. The sixth is an explicit request to look something up, and it also concerns an organization whose details might have changed.

Prompts 2, 3, 5 and 7 draw on stable knowledge or need no outside information, so Claude Opus 5.6 answers them directly. They cover a coding concept (established facts, math and science fundamentals are treated alike), creative writing, analysis of content already in the conversation, and a greeting.

**Shifting the line.** A system prompt can steer this behavior in either direction, toward searching more readily or toward direct answers. An enforced limit comes from `max_uses`, which caps the number of searches in a turn. In the Messages API it goes on the tool definition:

```json
{"type": "web_search_20250305", "name": "web_search", "max_uses": 5}
```